**Style guide: wording the `deny_reason` in an Inference hooks verdict**

Who reads a `deny_reason`? The person whose request was just blocked. With Inference hooks, a feature limited to Claude Enterprise organizations, Anthropic sends each governed request to your AI security server and waits for an allow or deny verdict. On a deny, the `deny_reason` text from your server is displayed to that end user, so it deserves the same care as any other interface copy.

**Name the change to make.** A reader should finish the message knowing how to proceed, for example which kind of content to take out.

| Weak | Better |
|---|---|
| `SCAN_E417` | Your message contains what looks like an access key. Remove the key and send the message again. |
| `rule 12 matched` | The pasted configuration includes a password. Delete that line and retry. |

The left column holds scanner codes. Your team can decode them, but the user cannot act on them.

**Stay within 500 characters.** Longer text is truncated at that length. Placing the instruction in the first sentence means a cut removes background and leaves the fix intact.

**Keep the diagnostic trail in your own records.** Dropping internal codes from the message costs your team no traceability. Save every verdict your server returns alongside its `reference_id`. Anthropic includes that same `reference_id` in the `inference_hooks_request_denied` compliance activity that it writes to the Activity Feed for each denial, so an analyst can go from the feed entry to your stored record. The rule number or scanner code can live in that record, where the people who understand it will look.